When an administrator switches the model router for unified Chat and Cowork on or off, for an organization or for a role, Claude's compliance activity feed records it. The entry returned by `GET /v1/compliance/activities` has the type `org_model_router_updated`, and the boolean `enabled` tells whether the router is on for that organization or role after the update. Check `enabled_for_admins` and `enabled_for_owners` too, since selecting the router for those built-in roles goes with `enabled` being false.